# Troubleshooting: answers and bills from a Claude Managed Agents session (Python SDK, beta)

In these snippets `BETAS` is the beta list, `solo` is an agent, and `env` is an existing environment.

**The session exists but the agent has no question.** Creating a session and sending the question are separate calls; the question travels as a `user.message` event. One environment can serve several sessions: the Claude Cookbook orchestrator-pattern notebook passes the same `env.id` to its team session and its solo session.

```python
session = client.beta.sessions.create(agent=solo.id, environment_id=env.id, betas=BETAS)
client.beta.sessions.events.send(
    session.id,
    betas=BETAS,
    events=[{"type": "user.message", "content": [{"type": "text", "text": QUESTION}]}],
)
```

**The saved answer is an early message or an empty string.** Do not stop at the first `agent.message`. Keep replacing the stored text whenever a non-empty one arrives, and leave the loop on `session.status_idle`.

```python
answer = ""
with client.beta.sessions.events.stream(session.id, betas=BETAS) as stream:
    for ev in stream:
        if ev.type == "agent.message":
            text = "".join(b.text for b in ev.content or [] if b.type == "text").strip()
            if text:
                answer = text
        elif ev.type == "session.status_idle":
            break
```

**The cost looks 100 times too high, or arithmetic on it fails.** The `amount` inside `usage.list_cost` is a string holding an integer number of cents, so `"265"` means $2.65. Convert it with `float(list_cost.amount) / 100`.

**A hand-kept price table is being used for the total.** It is unnecessary for a real bill. The session's own `usage.list_cost` is the total at public list rates:

```python
usage = client.beta.sessions.retrieve(session.id, betas=BETAS).usage
print(f"${float(usage.list_cost.amount) / 100:.2f}")
```